**My favorite parsing library isn't present when the Skill runs. Now what?**

*New to Agent Skills. I wrote a script around a library I use everywhere, and through the Claude API it can't be found.*

On the Claude API, a Skill can depend only on pre-configured packages, and yours evidently isn't among them. Adding it on the fly is not an option, since new packages can't be installed during execution and Skills there have no network access. The list of available packages is in the code execution tool documentation. Look there for a pre-installed package that does the same job and rewrite the script around it. For your next Skill, check that list before choosing libraries.